**Questions and answers for a content team considering the Descript plugin**

*What is it, and where is it listed?*
The Claude marketplace carries Descript as a plugin at claude.com/marketplace/plugins/descript-descriptinc. The listing calls Descript "a video and podcast editor you direct from Claude."

*What editing does Descript say it can do?*
By the listing's account, Descript can transcribe recordings, improve audio, add captions, apply brand styles, and remove filler words and retakes.

*We record tutorials and course lessons. Is there something for that?*
The component named edit-talking-head-video turns a raw talking-head recording, with vlogs, tutorials, and course lessons given as examples, into a finished video. It cuts retakes and filler words, tightens the pacing, and adds layouts, lower-thirds (text graphics low in the frame), and b-roll (supplementary footage).

*Can a newsletter become a video?*
Yes. The article-to-video component makes a short video from a newsletter, article, or blog post. Viewers read the key points as on-screen text, set over stock b-roll and music, and the format is made for sound-off feeds like LinkedIn and Instagram.

*What about advertising?*
For ads and promos, the plugin includes create-social-ad. It produces a piece of 15 to 60 seconds for Reels, TikTok, Shorts, or LinkedIn out of footage, product shots, or testimonials that belong to the user. It writes the hook and on-screen text first and cuts the ad afterward.